An engineer at a veterinary-clinic software vendor is writing a small HTTP wrapper so that deployment scripts can manage the instruction packages her agents rely on. Before she names any functions, she needs the full list of calls to cover.

Those packages are custom skills, and the Skills API on Claude Platform manages them. It has eight operations, all under `/v1/skills`. Four act on skills, and the same four actions are repeated for the versions of a skill:

```http
POST   /v1/skills
GET    /v1/skills
GET    /v1/skills/{id}
DELETE /v1/skills/{id}

POST   /v1/skills/{id}/versions
GET    /v1/skills/{id}/versions
GET    /v1/skills/{id}/versions/{version}
DELETE /v1/skills/{id}/versions/{version}
```

Each group covers create, list, get and delete, in that order. Her wrapper therefore needs eight functions, with `{id}` naming the skill and `{version}` naming one of its versions.